A smart-home agent on Claude Fable 5.1 sits on top of an open-source orchestration library, and nobody on the team knows whether the library quietly rewrites old messages between calls. It matters because the Claude API's prefix check passes a thinking block only while the system prompt, the tool list, and every earlier message are unchanged.

There are two ways to expose edits made by this harness, the code that builds requests around the model. The first is to run a session with `thinking.block_binding.prefix_mismatch_behavior` set to `"drop_block"`, which makes the API drop invalid blocks, and to log `input_transformations`. That setting requires the `thinking-binding-controls-2026-08-01` beta header.

The second is to capture the exact requests the library sends over a few normal turns. Consecutive requests should be the same up to the appended turns, and any earlier difference marks an edit.